`X-Deny-Reason` is the header on every refusal that srt-proxy, Anthropic's Sandbox Runtime proxy, answers itself in proxy-only mode. Four of its codes concern the target or the decider, the process that rules on requests:

| Code | Status | When |
| --- | --- | --- |
| `host_not_allowed` | 403 | A CONNECT or request to a host outside the decider's lists, or one the parent proxy answered with `403 unlisted` |
| `decider` | the decider's | The decider denied the request |
| `decider_unavailable` | 503 | No verdict in time, or the decider is gone |
| `address_not_allowed` | 403 | The target resolves only to addresses the proxy may not dial |